Two different symptoms in Claude Code can trace back to one corporate launcher mistake. A session may hang because a command in the script, for example one asking for a password, is waiting for input that won't arrive. Or a session may run without input intended for it, with no error shown, because that command consumed it first. In both cases something read standard input ahead of `exec`, and the remedy is to feed that command from `/dev/null`. Leaving standard input unread is required of every `CLAUDE_CODE_PROCESS_WRAPPER` launcher (v2.1.208 onward; Windows ignores the variable).